People who keep their books and business data in Finaloop can work with that material from their AI assistant, according to a plugin listing in the Claude marketplace. The plugin that offers this is called Finaloop. The marketplace page credits Finaloop itself as the maker, marks the plugin "Anthropic verified", and includes a link for viewing the plugin's source.